Mode `0400`, owner `65532` and group `65532` are the settings with which a new connect token is written to `data/connect-token` on a Docker Compose install of a Claude Enterprise MCP tunnel. The write replaces the stored token, so first confirm that your secrets manager holds the old one, and keep it there until it's revoked. Run this from the deployment directory:

```bash
(
  sudo -v && printf 'Connect token: ' && read -rs TOKEN; echo
  [ -n "$TOKEN" ] && printf %s "$TOKEN" |
    sudo install -m 0400 -o 65532 -g 65532 /dev/stdin data/connect-token &&
    sudo ls -l data/connect-token
)
```

The listing should show the current time and a size above zero.